`inline-tools-2026-09-15` is the beta for defining a tool inside a message, which gives tool definitions an append-only form under preserved thinking. It is documented for four platforms: the Claude API, Claude Platform on AWS, Claude Models on Google Cloud (Anthropic managed) and Microsoft Foundry. Claude in Amazon Bedrock (`bedrock-mantle`) and Google Cloud Vertex AI are not on that list.